Retrieving a Claude Managed Agents session after a `session.status_idled` webhook does not reveal why it went idle, and neither does the webhook payload. The reason sits in the session's event list, on the newest `session.status_idle` event. Check it before sending a reply, because one value changes what works: the session rejects new `user.message` events with a 400 until its budget is changed or removed. That value is `budget_reached` in the event's `stop_reason` field.